A machine learning researcher has a carefully written system prompt and an API key exported in her terminal. Before asking for help with a broken setup, she wants to know whether either could be changed or displayed.

The `/cwc-fix` command in Agent Battle, the Minecraft workshop on Claude Managed Agents in anthropics/cwc-workshops, addresses both in its "Don't" list. It tells Claude not to touch `AGENT["system"]` or any participant-edited config. The stated reason is that "the problem is infrastructure, not their agent." It also tells Claude never to echo the participant's `ANTHROPIC_API_KEY` value into the chat.

Under these instructions the repair work goes to processes, logs, cache files and restarts, while her prompt stays unedited and her key stays out of the conversation.